**Keyboard reference: keys that depend on settings in the Claude Code VS Code extension**

Some keys in the Claude Code VS Code extension behave according to a setting. This table lists them with their defaults.

| Key | Action | Setting | Default |
| :- | :- | :- | :- |
| Ctrl/Cmd+Enter | Send a prompt, replacing Enter | `claudeCode.useCtrlEnterToSend` | `false` |
| `Esc` | Stop Claude mid-turn | `claudeCode.escapeStopsClaude` | `true` |
| Cmd/Ctrl+N | Start a new conversation | `claudeCode.enableNewConversationShortcut` | `false` |
| Cmd/Ctrl+Shift+T | Reopen the most recently closed Claude session tab | `claudeCode.enableReopenClosedSessionShortcut` | `true` |

On a default setup, then, Enter sends, `Esc` interrupts, and Cmd/Ctrl+Shift+T restores the last Claude tab you closed, while Cmd/Ctrl+N starts a conversation only after you enable it.

`claudeCode.escapeStopsClaude` needs extension v2.1.330 or later. Disabling it removes one job from `Esc`: you halt a turn by clicking **Stop**. The key goes on closing menus and declining permission requests and questions.

`Tab` has a role of its own. Once Claude has replied, the empty prompt box in the chat panel may hold a suggested next prompt, shown in gray italics. Pressing `Tab` takes the suggestion, and sending it is a separate step. Suggestions have a cost, because each relies on a short background request that counts against your plan's usage limits or your API costs. They are governed by `claudeCode.promptSuggestions`, which defaults to `true` and requires v2.1.326 or later. Unchecking it switches suggestions off for new and reopened sessions.